Running a Claude Managed Agents agent on a cron timetable requires a `name`, an `agent`, an `environment_id`, the `initial_events` that kick off each run, and a `schedule` like this one:

```json
{"type":"cron","expression":"0 7 * * 1","timezone":"America/Los_Angeles"}
```

The same request may add `vault_ids`, `resources` (memory, file or GitHub) and a `budget` shaped like a session's, which is applied per run. Reading `schedule.upcoming_runs_at` in the response confirms the timing. The result is a scheduled deployment, made with `ant beta:deployments create` or `POST /v1/deployments?beta=true`.